A site reliability engineer looks after the custom commands that her team's Claude Code setup runs automatically. She had two blind spots: she could not see how much output those commands produced, and when one ran too long on prompt submission, she could not tell which one.

The commands are hooks, and Claude Code 2.1.280 helped with both problems. For output, the release added two things to the `hook_execution_complete` OpenTelemetry event: hook output sizes, and the number of oversized outputs saved to a file. For timeouts, it improved the UserPromptSubmit hook timeout notice and the debug log so that both name which hook command timed out. She can read sizes from the telemetry event and find the slow command in either the notice or the debug log.